# The auto-compact window in Claude Code

Every model has a context window of fixed size, and a long Claude Code conversation gradually fills it. The auto-compact window is the fill level that the conversation can reach before Claude Code compacts it. It has a hard ceiling: however the value is supplied, Claude Code never lets it exceed the context window of the model in use.

The window can be set with different reach.

**One model.** Typing `/autocompact 500k` in a session sets the window for the model currently selected. The size takes effect right away and is written to user settings, keyed to that model in `modelSettings`, so later sessions on the model reuse it. A higher-priority scope, for example managed settings, wins if it defines a window for that model or for every model. In that case the command stores the value, the session keeps the other scope's window, and the command reports this. Versions of Claude Code before v2.1.288 did not keep per-model windows: the command wrote a single top-level `autoCompactWindow` that applied to every model.

**All models.** The `autoCompactWindow` key in a settings file covers every model:

```json
{
  "autoCompactWindow": 200000
}
```

Placed in `~/.claude/settings.json`, this sets 200,000 tokens. If the same file also holds a window that `/autocompact` saved for a particular model, that model uses its own saved window.

**One launch.** Starting with `claude --autocompact 500k` sets the size for that run only. The flag beats a window from any settings scope, managed settings included, and leaves the saved setting untouched.